A solar panel installer's office network sends outgoing traffic through a forward proxy. Some time ago, an engineer built container images for that proxy so that claude.ai could reach the job-scheduling MCP server. She is now verifying a newer release and hopes to keep using the images she already has.

With an MCP tunnel in Claude Enterprise, that reuse isn't the right move. If images for a forward proxy were built on a release different from the one being verified, she builds them again on the verified release.

In practice, she takes the chart version and three digests from the MCP tunnel releases page and compares that release with the one her images were built on. She checks the signatures with cosign 3 or later, and since the releases differ, she rebuilds on the new one.